**Why keyword matching is used for legal skill search**

Registries of community legal skills are small enough that fuzzy search would be overkill, so a plain keyword match against each skill's name and description is treated as sufficient. Where a registry sorts its skills into categories, a user can also browse category by category. That reasoning comes from the search step of `registry-browser`, a skill in the Legal Builder Hub plugin that Anthropic publishes in anthropics/claude-for-legal.